**`ANTHROPIC_MODEL` in `~/.bashrc`**

`~/.bashrc` is the config file where bash users export `ANTHROPIC_MODEL`, the environment variable that sets Claude Code's default model for all future terminal sessions. Bash is the default shell on Linux. Append the export with your model ID, and run `source ~/.bashrc` to apply it. Then close the terminal completely, open it again and start `claude`. The commands below select Fable 5.2.

```bash
echo 'export ANTHROPIC_MODEL="claude-fable-5-2"' >> ~/.bashrc
source ~/.bashrc
```